Users on third-party (3P) deployments of Claude Desktop could find a new entry in the model picker from 2026-07-01, provided that their organization had access to the model. The version that made the change was v1.17377.2. Organization access was the stated condition for the addition, and the model in question was Claude Fable 5.